MCP authorization tokens are never stored by a Claude API message thread (beta), and neither are MCP server URLs or the container `id`. The thread keeps the conversation, `system` and `tools` from the create request, but these three items have to come from you. Include `mcp_servers` and `container` on each request that uses them, continue requests included. The token may differ from one request to the next, so replacing it does not call for a new thread.